Consider a drain loop for a self-hosted Claude Managed Agents environment that gives the item handler a work ID, session ID, environment ID and environment key, and nothing else. A session with a memory store attached fails at claim time under that loop, since the worker lacks what it needs to mount the store. The missing piece is the claimed item's `secret`. Pass it for every item, whether or not you expect memory stores: as `work_secret` in Python, `workSecret` in TypeScript, or `WorkSecret` in Go.